**A friendlier label without new sign-ins**

Teachers at a school network see a connector called `internal-search` in Claude Desktop on 3P and keep asking what it does. Ben, the administrator, wants it to read "Lesson Library" without making everyone sign in again.

The connector is a managed MCP server, one that Ben deploys to users' devices. For users of Claude Desktop 20.24353.0 or later, he sets `displayName` (**Display name**) in its entry and leaves `name` untouched:

```json
{
  "name": "internal-search",
  "displayName": "Lesson Library",
  "transport": "http",
  "url": "https://mcp.example.corp",
  "oauth": true
}
```

Teachers then keep their sign-ins and the choices they made for the server's tools. Any rule that refers to the server continues to use `name`, so those rules still say `internal-search`. Anyone on an earlier Claude Desktop version also keeps seeing `name`.